**We only justified prompt caching on cost. Is there a capacity argument for keeping entries alive between bursts, too?**

There is. On the Claude API, cache reads don't count toward input-token rate limits on most models. When an entry survives an idle gap, the next burst reads the shared prefix from the cache, and those tokens stay out of the input-token count. Keeping entries alive can therefore raise effective throughput in addition to cutting cost.

Two limits apply to that argument. Haiku 3.5 is the documented exception, so don't assume the benefit there. The behavior is also described for the Claude API specifically, and the rate-limits documentation has the details.